Rosa runs a small web agency. She installed a formatting plugin from her company's marketplace and, months later, a fork of it from a community marketplace. Both show as enabled when she opens `/plugin` in Claude Code, yet the fork's automatic check after file edits never fires.

The explanation is a name collision. A plugin's manifest name is the `name` in its manifest, and Rosa's two plugins share one. When two plugins with the same manifest name, installed from different marketplaces, are both enabled, Claude Code lists both as enabled in `/plugin` but leaves out the hooks of one of them. An enabled row is therefore no proof that a plugin's hooks are running.

To run the fork's hooks, Rosa disables or uninstalls the other copy and runs `/reload-plugins`. That fix isn't available if managed settings turn on the other copy.